**Q: New to Claude Managed Agents. A teammate hard-coded an agent version in our session-creation code "for safety". Does that matter when I ship a prompt fix?**

Yes, it makes the fix a two-step job. In Managed Agents (beta), an `agents.update()` call that changes the agent creates a new version under the same agent ID. Only new sessions that don't pin a version pick it up. Your teammate's hard-coded version is a pin, so that code goes on creating sessions from the old version, with the old prompt.

After the update, change the pinned version in your code to the new one. Sessions that already exist are unaffected by either step, because they keep the version they started with.